**When the commit and PR take longer than the fix**

A five-minute fix can be followed by fifteen minutes of naming a branch, wording a commit message and writing a pull request description. That ceremony can be delegated in one sentence. After finishing a change, stay in Claude Code and type:

```
commit this with a good message and open a PR
```

This works because Claude Code handles the whole git flow, including branches, conventional commit messages and summarized pull requests. The fix itself can go in the same request, as in asking it to fix an off-by-one error, commit, and open the PR.